**`/desktop` and `claude --desktop` on Windows Arm**

The `/desktop` slash command and the `claude --desktop` flag became available on Windows computers with Arm processors in Claude Code 2.1.334, released on December 1, 2026. Both forms were added for Arm computers in that one version. The flag is given on the command line:

```
claude --desktop
```